A procurement manager at a shipping company that uses Claude Enterprise gets a question from her security lead: has Anthropic released a way for the company's own inspection server to check what goes into Claude, and can they try it yet?

The feature is inference hooks, which Anthropic describes as inline data loss prevention (DLP) for Claude Enterprise. It is inline because the check happens in the path of each request, before content reaches Claude. Anthropic announced inference hooks on August 5, 2026, and made it available that same day in beta for Claude Enterprise customers. Her company qualifies as such a customer, though she should note in her reply that the launch was a beta. To start, Anthropic directed customers to the documentation for configuring the organization's DLP server and enforcing policy across Claude Enterprise surfaces.